A startup's only backend engineer needs sign-in for a new app and is about to type "build a user authentication system" into Claude Code. Anthropic's agentic coding guide uses that exact request as its example of what to replace. For test-driven development, where tests come before the implementation, the guide recommends starting with test specifications. The engineer's first request should ask Claude Code to write comprehensive tests, with cases that define exactly what success looks like. The guide lists four areas for these cases: authentication flows, edge cases, error handling and security requirements. The reasoning is that massive, unbounded tasks often give poor results, while test-driven development provides the tool with guardrails and clear success criteria.